Docker Desktop on macOS and rootless Docker need no ownership change for the directory holding the key that signs agent identity tokens in self-hosted Claude Managed Agents. Other Compose setups do. An archive with a `compose` directory also requires relocating the key first, using `mv agent-identity compose/agent-identity`. Setup ends with `docker compose up -d` in the Compose file's directory, not with a restart. The ownership command, issued from wherever `agent-identity` now sits, is:

```bash
sudo chown -R root:root agent-identity
```